# Briefing: the Zoom plugin's OAuth error reference

**What it is.** The anthropics/knowledge-work-plugins GitHub repository holds a partner-built Zoom plugin for Claude, which helps plan, build and debug Zoom integrations. Inside its oauth skill, the file `partner-built/zoom-plugin/skills/oauth/references/oauth-errors.md` catalogs Zoom OAuth error codes. Each row gives a code, its message, a possible cause and recommended guidance, and the file credits Zoom's OAuth developer documentation. A short symptom-and-check table follows the main list.

**Errors tied to an app, an admin or a user.** When the app itself has been disabled, Zoom returns 4717, "The app has been disabled", and the developer contacts Zoom support to enable it. When an admin has turned off pre-approval for the app for users under an account, the result is 4738, "The token is disabled by admin.", which also goes to Zoom for support. When a user has been removed from an account after a refresh token was issued for them, 4735 might follow, with the message "The owner of the token does not exist." It means the token's user ID doesn't exist. That ID sits in the token's `uid` field, and the guidance is to verify that the `uid` is valid and entered correctly.

**Errors tied to the token's scopes or signature.** Code 4711 carries the message "Refresh token invalid.", and its stated cause is a mismatch between the scopes of the token and the scopes of the client. Comparing the two is the recommended check. Code 4724, "Exception error message.", is raised when the header carries an invalid JWT, a signed token. The developer confirms that the JWT is signed correctly and that the token sent in the header is valid.